Several independent routes can lead to an estimate of a drug's true effect: translating the phase 2 result, reading through from the class or reference class, or a mechanism-based construction. The Clinical Trial Forecast skill in anthropics/life-sciences plots these as horizontal point-and-interval bars, shades the corridor where they converge and marks the simulation median. When there is just a single construction, one axis carries the phase 2 point estimate, shrunk estimate, attenuated true-effect distribution and design assumption instead. The skill's `sim_finalize` prompt names this figure `anchor_convergence.png`.